**My scenario had a mistyped resource URI, so why did the load test still run?**

*Last week a mistyped tool name stopped the MCP Inspector immediately. I assumed it validated everything in a `--load-scenario` file against the server.*

Only tools get that check. A missing tool exits `5` with `tool_not_found` before the clock starts. Resources and prompts are not checked up front, because a server may serve URIs or prompts that it doesn't list. A bad one runs with the rest of the mix and shows up as that step's `errors` in the summary's `steps` array. Take this step, where `readme` is misspelled:

```json
{ "method": "resources/read", "uri": "docs://raedme", "weight": 2 }
```

The run proceeds, and the failed reads are counted against that step.